Whether a private-markets firm's staff are new to Claude or want to extend its use across a whole team, Anthropic has an on-demand session intended for both situations. The roles it addresses are deal teams, analysts, people in portfolio operations, and professionals in investor relations (IR). That session, which shows how Claude handles the documents and daily workflows of investing, is called "Claude for Investing Teams."